Imagine a Claude API chat product that sends easy turns to one model and hard turns to another, raises effort at the top level when a task gets tricky, and adds an entry to `tools` halfway through. All three moves change a setting while the conversation is under way, as would rewriting `system` or switching thinking at the top level. Such changes conflict with a message thread, which saves uploads by sending only new messages after the first call and keeps part of the request fixed.